# Agent view in Claude Code: one screen for background sessions

Agent view is the Claude Code screen for dispatching and managing background sessions. It opens from the shell with this command:

```bash
claude agents
```

A background session is a complete Claude Code conversation that continues to run with no terminal attached to it. You can open one, reply to it and leave again whenever you like. Closing agent view does not stop the work. The sessions carry on while you are away and are listed again the next time you open the screen.

The layout answers three questions: what is running, what needs your input, and what is done. A line across the top counts the sessions that are awaiting input, working and completed. Below it, sessions are grouped under the headings Needs input, Working and Completed. Each session takes up one row, which gives its name, its latest status or question, and a time. The bottom of the screen holds an input for describing a new task and a row of keyboard hints.

This arrangement suits several independent tasks that Claude can handle without being watched at every step. A developer might dispatch a bug fix, a pull request review and an investigation of a flaky test, which produces three rows. The developer then keeps working in another window and returns when a row shows a question or a result. Reading the rows replaces scrolling through three transcripts to learn where each task stands.

Agent view is in research preview, so its interface and keyboard shortcuts may change as the feature evolves.